Tomás maintains a Windows app for virtual cooking workshops. He already has an object for each participant, but he cannot see how to get from a participant to that person's picture, or how to tell whether their camera is on.

The answer is at Level 4 of the Zoom Video SDK's tree of singleton objects, the level of per-user objects. The partner-built Zoom plugin in anthropics/knowledge-work-plugins shows both in its Windows guide "SDK Architecture Pattern":

```cpp
IZoomVideoSDKCanvas* canvas = user->GetVideoCanvas();
IZoomVideoSDKRawDataPipe* pipe = user->GetVideoPipe();
```

`user` is an `IZoomVideoSDKUser` from Level 3. `GetVideoCanvas()` returns an `IZoomVideoSDKCanvas`, on which the guide calls `subscribeWithView(hwnd, aspect, resolution)` to subscribe to that user's video. `GetVideoPipe()` returns an `IZoomVideoSDKRawDataPipe`, which the guide uses to check `getVideoStatus().isOn`. Each participant has their own canvas and pipe, so Tomás asks each user object in turn.